For the second slide of a company profile, a vice president wants five years of sales drawn across the whole page rather than squeezed into a corner. The fsi-strip-profile skill in Anthropic's anthropics/financial-services repository (investment-banking plugin) allows full-slide charts after the first page, and its line chart example is meant for those subsequent slides. Written in PptxGenJS, the JavaScript slide library, it spans the full width of a 4:3 slide, with positions in inches. It uses `pptx.charts.LINE`, visible values, a smoothed line, 11pt labels and a 14pt bold title.

```javascript
slide.addChart(pptx.charts.LINE, [{
  name: 'Revenue ($B)',
  labels: ['FY21', 'FY22', 'FY23', 'FY24', 'FY25E'],
  values: [44.5, 46.7, 48.5, 51.4, 54.2]
}], {
  x: 0.3, y: 1.2, w: 9.4, h: 5.5,
  chartColors: ['FF6B35'], showValue: true, lineSmooth: true,
  dataLabelFontSize: 11, catAxisLabelFontSize: 11, valAxisLabelFontSize: 11,
  title: 'Revenue Trend & Forecast', titleFontSize: 14, titleBold: true
});
```

The values are sample data.